**Valid values for `allowed_callers`?**

*Custom tool, Claude beta Messages API. Which strings does `allowed_callers` take, and is it required?*

The field is optional on a custom tool definition, and it is an array. Four strings are accepted:

- `"direct"`
- `"code_execution_20250825"`
- `"code_execution_20260120"`
- `"code_execution_20260521"`

The three code execution values each end in a date suffix, so copy them exactly. A bare `"code_execution"` is not among the accepted values. This definition lists two callers:

```json
{
  "name": "lookup_order",
  "input_schema": {"type": "object"},
  "allowed_callers": ["direct", "code_execution_20260521"]
}
```